**Sending PDFs, plain text or custom content to Claude as a document**

In the Claude Messages API, a PDF can travel as base64 data (source type `base64`, media type `application/pdf`) or by address (source type `url`). Plain text uses source type `text` with media type `text/plain`. Your own string, or an array of text and image blocks, uses source type `content`, while a `file_id` uses source type `file`. All five belong in the `source` of a `document` block.

```json
{"type": "document", "source": {"type": "text", "data": "Meeting notes...", "media_type": "text/plain"}}
```

```json
{"type": "document", "source": {"type": "content", "content": [{"type": "text", "text": "First part."}]}}
```